An AKS pod calling the Claude API through Entra Workload Identity relies on three environment variables: `AZURE_CLIENT_ID`, `AZURE_TENANT_ID` and `AZURE_FEDERATED_TOKEN_FILE`. To receive them, label the pod and point it at an annotated Kubernetes service account, as in these manifest fragments:

```yaml
# Pod
metadata:
  labels:
    azure.workload.identity/use: "true"
spec:
  serviceAccountName: claude-inference
```

```yaml
# ServiceAccount named claude-inference
metadata:
  annotations:
    azure.workload.identity/client-id: <IDENTITY_CLIENT_ID>
```

`<IDENTITY_CLIENT_ID>` stands for the client ID of the user-assigned managed identity. With the label, the account name and the annotation in place, the component that adds the variables is the `azure-workload-identity` webhook.